A car-restoration magazine reaches Claude through the Converse API on Amazon Bedrock (bedrock-runtime). Its long rebuild walkthroughs get cut off, and the developer wants them continued from the stopping point.

Resumable Messages, which finishes a paused response with a resumption token, is in beta on Amazon Bedrock, but on bedrock-runtime it works through InvokeModel only. The magazine's Converse calls would have to move to InvokeModel. Neither Amazon Bedrock nor Amazon Bedrock (bedrock-runtime) offers the feature in AWS GovCloud.

If the team would rather change platform, the beta is also available on the Claude API, Claude Platform on AWS, Microsoft Foundry, and Claude Models on Google Cloud, in both the Anthropic managed and the Google managed form. The beta header is `resumption-2026-10-08`, and on a cloud platform the requests use that platform's credentials.